Two environment variables tell the healthcare plugin's FHIR connector which EHR (electronic health record system) to reach. `FHIR_BASE_URL` holds the FHIR R4 base address, and `FHIR_CLIENT_ID` holds the SMART client ID of the organization.

```jsonc
"env": {
  "FHIR_BASE_URL": "https://<your-fhir-r4-base>",
  "FHIR_CLIENT_ID": "<your-org's-SMART-client-id>"
}
```

This block goes into the `"fhir"` entry of the plugin's `.mcp.json`. That entry launches the experimental mcp-server-fhir from anthropics/healthcare with `"command": "node"` and `"args": ["${CLAUDE_PLUGIN_ROOT}/servers/fhir/src/index.mjs"]`.